The input of a Claude Code `Interrupt` hook (Claude Code v2.1.335 or later) contains the common input fields plus `source`, `reason`, and an optional `via`. Filtering uses `source`: set the hook's `matcher` to one of its values, and leave `matcher` out to run for every source. After `Esc` during a response, the input looks like this:

```json
{
  "session_id": "abc123",
  "transcript_path": "/Users/.../.claude/projects/.../00893aaf-19fa-41d2-8238-13269b9b3ca0.jsonl",
  "cwd": "/Users/...",
  "permission_mode": "default",
  "hook_event_name": "Interrupt",
  "source": "user",
  "reason": "stop",
  "via": "terminal"
}
```